**I need the research workers in my Managed Agents session to stay on their question and cite what they find. Any prompt wording to borrow?**

The example worker in Claude Managed Agents (beta), "Web researcher" on `claude-haiku-5-5`, uses a two-sentence `system` prompt, passed in Python to `client.beta.agents.create(...)`:

```python
system="Answer exactly the question you are given. Search and read as much as you need, then report concise findings with a source URL or file path for every claim."
```

The first sentence limits scope to the delegated question. The second leaves the amount of reading open but asks for a concise report with a reference behind every claim. Only the worker's report returns to the coordinating lead agent, so a short report helps keep the lead's context small. The URLs and file paths give the lead, which verifies sources itself, something to check.